Inputs and outputs of a renewal risk audit stay in one place when Claude Cowork is pointed at a single folder. A user might gather `q3-renewal-book.csv`, `usage-90d-by-account.csv`, and `exec-commitments-open.md` under `Renewals / FY26-Q3`. Cowork reads those files, then saves the finished audit there along with the link to the shareable artifact. The location chosen this way is the working folder.